**Sharing a customized /call-prep skill**

A customized /call-prep skill in Claude Cowork carries a team's discovery framework, objection playbook and sheet format. /call-prep begins as the Sales plugin's skill for preparing sales calls, and the customized version can be shared with teammates. Once it is shared, every rep walks into calls with the same prep, and managers can read any sheet the same way.